**Worked example: a Next.js project and the CKEditor plugin for Claude**

A developer with a Next.js application wants the CKEditor 5 rich-text editor, with track changes. The CKEditor plugin for Claude, from the plugin marketplace on claude.com, is used by asking Claude for help with a CKEditor task, after which the plugin guides the process. The developer starts with one of the prompts that the plugin's listing suggests: "Set up CKEditor with premium features in my Next.js project".

That prompt fits because track changes is one of the premium features the plugin supports, alongside collaborative editing and AI writing assistance.

According to the listing, the plugin can detect the existing project setup, namely its Node version, bundler and framework, and it tailors the integration steps accordingly. Here the framework it would be working with is Next.js.

Suppose the editor later fails to appear. The developer can turn to another suggested prompt: "Troubleshoot my CKEditor integration — the editor isn't rendering". The listing states that the plugin encodes CKEditor's official best practices and guards against common pitfalls, and it names mismatched package versions, deprecated import patterns, duplicate imports and SSR (server-side rendering) hydration errors as examples.

Once the editor renders, a further suggested prompt, "Configure the CKEditor toolbar with image upload and markdown support", moves on to the toolbar. A developer on React instead of Next.js could have begun with "Add CKEditor 5 to my React app".